**What does the Code Modernization deny rule miss, and why am I still getting shell prompts in accept-edits mode?**

The rule `Edit(/legacy/**)`, recommended for the Code Modernization plugin for Claude Code, covers Claude's file tools and the shell commands it recognizes. A script that opens files itself is outside it. For that reason the README advises keeping Bash on a prompted permission mode during the two steps that fan out many writing agents at once: `uplift` step 5b and `reimagine` phase E.

The prompts are expected. Shell commands still ask in accept-edits mode, including `python3` scripts, `scc`, `rsync`, your build and test commands, and anything outside the workspace. You can add allow rules for those you trust.